A law-firm intake tool stores each client conversation and reloads it when a paralegal returns days later. After the team rewrote the system prompt and reworded a tool description, reopening old threads on Claude Fable 5.2 began returning 400 errors.

The cause is the prefix check. On Claude Fable 5.2, a request that fails this check gets a 400 error. Resuming a stored conversation after a change to `system`, `tools`, or an earlier message can fail it, and the team changed two of those three.

The fix is to apply system prompt edits and tool description edits to new conversations only. Threads that began before the rewrite keep the `system` and `tools` values they started with, and their earlier messages stay unedited. Conversations created after the rewrite get the new text. The same rule covers removing lines from the system prompt.